The IHME GBD connector for Claude works by retrieval. It pulls results directly from the database of the Global Burden of Disease (GBD) study, which comes from the Institute for Health Metrics and Evaluation (IHME). Its Claude marketplace listing also states a limit on what it does: the connector "does not model or generate new values." What it supplies to Claude are results already held in the GBD database.